**Decision guide: which DoubleVerify plugin skill fits the moment**

The DoubleVerify (DV) plugin for Claude includes three skills, named dv-feedback, dv-program-context and dv-reporting, alongside a connector called Dv that connects to mcp.doubleverify.com. Each skill's description in the Claude marketplace listing states a condition for its use, and those conditions can be read as three questions.

**Are DV MCP tools present in the session?** If they are, dv-reporting loads first. Its instructions say that it must be loaded before any DV MCP (Model Context Protocol) tool is called.

**Does the DV data tool require a `program_id` argument?** Whenever it does, dv-program-context applies. Its job is to establish which PIAM program the current chat will use. The procedure has two parts: a call to `list-my-programs`, and a confirmation of the choice with the user. The scope given for that choice is the current chat.

**Has the user explicitly asked to leave feedback?** In that case dv-feedback is the skill to use. The listing gives sample requests, among them "send feedback to DV" and "log a bug". The material it handles is user-volunteered feedback about the DV agent plugin, and the destination is DoubleVerify's analytics logs.

The user plays a different part in the last two skills. With dv-program-context, a tool's required argument starts the process and the user is consulted to confirm the program. With dv-feedback, the user starts the process by asking, and the skill writes down what the user offers.